**Which Claude API headers track Priority Tier capacity?**

*We use Priority Tier and want to monitor its token limits. Should every Claude API integration expect these headers?*

No, they are for Priority Tier only. Six headers cover it, three for input tokens and three for output tokens:

```
anthropic-priority-input-tokens-limit
anthropic-priority-input-tokens-remaining
anthropic-priority-input-tokens-reset
anthropic-priority-output-tokens-limit
anthropic-priority-output-tokens-remaining
anthropic-priority-output-tokens-reset
```

A `-limit` value is the maximum number of Priority Tier tokens of that kind allowed within any rate limit period. A `-remaining` value is the number of Priority Tier tokens left before you are rate limited, rounded to the nearest thousand. A `-reset` value is the RFC 3339 time when that Priority Tier limit is fully replenished. Their prefix is `anthropic-priority-`, so a filter matching only `anthropic-ratelimit-` will miss them.